Cache rate is one of the metrics in the **Rate Limit - Input Tokens** chart on the Claude Console's Usage page. It is the percentage of input tokens that were read from the cache. The chart shows it along with the hourly maximum uncached input tokens per minute and the current input tokens per minute rate limit, so a Claude API organization can check its caching rate and learn how to improve it.